A 97% reduction in the time critical vulnerabilities stay open is the lead result in a claude.com case study about enterprise security. The study says remediation cycles that used to take days or weeks shrank to minutes. These results are attributed to customers of Cogent, the North American startup whose agents use Claude to automate vulnerability investigation, prioritization and remediation.